Generated SQL sometimes fails to run, whether from a syntax error or another execution problem. To recover, the Claude Cookbook's Text to SQL guide (September 23, 2024) runs each query and, after a failure, sends the error to Claude (`claude-sonnet-5-5` in the Python notebook) with a request for an improved version. Repeating this makes it more likely that the final query is valid and executable. The guide's name for the technique is query self-improvement.